Students in Professor Okonkwo's Zoom seminars ask several questions at once, and her department's Windows helper app posts its answers as new messages. She asks the developer whether an answer can join the existing conversation about a question instead.

The Windows Meeting SDK chat example in the Zoom plugin, part of Anthropic's knowledge-work-plugins repository, includes a `sendThreadedReply` function for this. A thread is identified by an ID, and the reply is attached to it by calling `SetThreadId(threadId)` on the `IChatMsgInfoBuilder`. The example makes that call alongside `SetReceiver(0)`, meaning everyone, and `SetMessageType(SDKChatMessageType_To_All)`, all before `Build()` and `SendChatMsgTo`. For incoming messages, its listener reads the thread ID with `chatMsg->GetThreadID()`.

```cpp
builder->SetContent(message);
builder->SetReceiver(0);
builder->SetMessageType(SDKChatMessageType_To_All);
builder->SetThreadId(threadId);  // Reply to existing thread

IChatMsgInfo* msgInfo = builder->Build();
if (msgInfo) {
    g_chatController->SendChatMsgTo(msgInfo);
}
```